Agent platforms are converging on showing services to models in the form of filesystems, and the Model Context Protocol already has a starting point for that pattern. Content in MCP Resources is addressed by URI, and the specification reserves wording for one URI scheme that marks "resources that behave like a filesystem". That scheme is `file://`. Both observations appear in the Filesystems Working Group charter as the reasons the group was formed to bring filesystem semantics to Resources.